Someone who wants to put a website or web app online, keep its data, and let visitors have their own accounts can do all of this directly from Claude through a plugin. The Claude marketplace lists that plugin under the name Macaly Cloud. Building, publishing, data storage and user accounts are the capabilities that its marketplace page names first.